**We already have an internal approvals tool that handles all sorts of requests at our company. When someone on our Claude Enterprise plan asks for a higher spending cap, I'm assuming we could run that decision through our own tool. Is that right?**

Yes, that is right. Claude Enterprise admins can manage member spend limits through the Claude Enterprise Admin API, and they can also use it to approve or deny requests for higher limits. Because those actions are available through an API, admins can connect their own approval tools. In your case, the decision on a member's request for a higher limit could be made in your internal tool, which then approves or denies the request through the Admin API.